Express `.json()` and Flask `.get_json()` are the wrong way to obtain the body of a Claude Managed Agents webhook for verification. Re-serializing JSON changes the bytes, and changed bytes break the MAC, the code that authenticates the delivery. The beta SDK method `client.beta.webhooks.unwrap()` must be given the raw request body. A Python Flask handler reads it like this:

```python
event = client.beta.webhooks.unwrap(
    request.get_data(as_text=True),  # raw body
    headers=dict(request.headers),
)
```